**Q: What values do speed, inference geo and sort order take in Claude's organization Analytics API?**

Each is a two-value string type in the Claude platform's beta organization Analytics API:

```
BetaAnalyticsSpeed = "fast" or "standard"
BetaAnalyticsUsageCostInferenceGeo = "global" or "us"
BetaAnalyticsUsageCostSortOrder = "asc" or "desc"
```

Speed, `BetaAnalyticsSpeed`, is either `"fast"` or `"standard"`. Inference geo, `BetaAnalyticsUsageCostInferenceGeo`, is either `"global"` or `"us"`. Sort order, `BetaAnalyticsUsageCostSortOrder`, is either `"asc"` or `"desc"`. All six strings are lowercase. The value `"standard"` also appears in a separate type, `BetaAnalyticsServiceTier`, so the string alone does not tell you which type it belongs to.